Claude's NPI Registry connector can find US healthcare providers by specialty and location, which helps with building networks, identifying referral partners or analyzing provider availability. Sample prompts include:

- "Find all cardiologists practicing in Boston, Massachusetts"
- "Search for nurse practitioners in ZIP code 90210"
- "Find all general acute care hospitals in New York"

NPI stands for National Provider Identifier.